**"Cloud session"** is the wording Claude Code adopted in several places in version 2.1.274. The GitHub line shown by `/status` now reads "Cloud sessions". Messages from `/web-setup`, from `/ultrareview` and from teleport say "cloud session" where they previously said "Claude Code on the web".